**What starts the background work, and what closes it**

Background work needs a signal to begin and a report at the end. The Python async tools tutorial client for Claude Managed Agents (beta) waits for the agent's call to appear on the event stream before it starts a thread:

```python
case "agent.custom_tool_use" if event.name == "deploy":
    threading.Thread(target=deploy, args=(event.id, event.input)).start()
```

No result goes out until the deploy has completed or raised an error. The client skips checking each call's permission outcome, so it suits only tools on `always_allow`. The opening signal is `agent.custom_tool_use`, and the closing report is `user.custom_tool_result`.